**Decision guide: the questions behind Nevis's choice of Claude Opus 4.5 and Claude Haiku 4.5**

Nevis, an AI platform that automates administrative work for financial advisors, selected Claude Opus 4.5 and Claude Haiku 4.5. Its reasoning can be arranged as five questions. Each answer is Nevis's own finding, as reported in Anthropic's case study.

1. **Which models balance accuracy, speed and reliability?** Nevis found that Opus 4.5 and Haiku 4.5 consistently delivered the best combination of the three for financial services.

2. **How often does the model invent things, and does it follow long instructions?** In the testing behind that selection, Claude showed materially lower hallucination rates than comparable models and adhered more tightly to complex, multi-step instructions.

3. **Does a whole meeting fit in one request?** The other models that Nevis evaluated required chunking, meaning that a transcript had to be split into pieces, an error-prone step. Claude processed an entire meeting transcript in a single request, which removed it.

4. **Does the test resemble the job?** Nevis developed a targeted set of synthetic evaluation datasets that closely approximate financial advisers' day-to-day tasks and processes. CPO Philipp Burda said the company's agents need "a combination of strong logical reasoning capabilities and deep finance domain expertise," and that Anthropic's models outperformed other models on these internal, tailor-made evaluations. Nevis runs Claude models in its production agentic pipelines.

5. **How much integration work follows?** Claude was powering real operations at Nevis within days. The team uses Pydantic AI for its meeting intelligence products, which made integration straightforward. For search and document analysis across client data and communications, it works directly with the Anthropic API through the Python module.